# Reference sheet: the ten tools in QuickDesign's MCP table

QuickDesign's remote MCP (Model Context Protocol) server is being released in phases. The quickdesign skill's MCP reference, in the anthropics/claude-plugins-community repository, explains that Phase 1 ships read-mostly tools so that the OAuth and transport plumbing is battle-tested before paid generation is added. Its table, headed as Phase 1, lists ten tools, each at a cost of 0. Nine of the ten carry a "(Phase 2)" label beside their names.

## Spy Brands tools

Spy Brands is QuickDesign's competitor ad library.

| Tool | Purpose | Label |
|---|---|---|
| `quickdesign_spy_search_brands` | Search the library by name | None |
| `quickdesign_spy_get_brand` | Single brand by id | (Phase 2) |
| `quickdesign_spy_get_brand_ads` | List a brand's ads | (Phase 2) |
| `quickdesign_spy_best_ads` | Top performing ads across the library | (Phase 2) |
| `quickdesign_spy_trending_ads` | Trending feed | (Phase 2) |
| `quickdesign_spy_add_brand` | Register a new brand on demand | (Phase 2) |

The search tool is the only one of the ten without the label. It is diacritic-insensitive and tolerates prefixes and suffixes.

## Models, costs, designs and Brand DNA

| Tool | Purpose | Label |
|---|---|---|
| `quickdesign_models` | List active AI models with categories and cost shape | (Phase 2) |
| `quickdesign_calculate_cost` | Compute the exact credit cost for a model plus params | (Phase 2) |
| `quickdesign_design_list` | List the user's saved designs | (Phase 2) |
| `quickdesign_brand_scrape` | Brand DNA scrape of colors, fonts and logo | (Phase 2) |